The comps-analysis skill in Anthropic's financial-services repository says how to separate individual companies from summary statistics in a comparable company spreadsheet. Its optional Excel formatting checklist calls for one blank row between the company data and the statistics rows, such as the median and percentile rows. It also says there should be no separate "SECTOR STATISTICS" or "VALUATION STATISTICS" header rows. Like the rest of the checklist, both items can be adapted to user preferences.